On a Windows desktop at a veterinary clinic, a developer is writing a script that turns appointment lists into reminder messages with Claude. He signed in successfully from a Linux terminal window on that PC, but when he launches the script from a regular Windows prompt, it doesn't pick up his sign-in.

On Windows, the `ant` CLI, the command-line tool for the Claude API, can be installed inside Windows Subsystem for Linux (WSL) using the curl command:

```bash
curl -fsSL https://platform.claude.com/install/ant.sh | sh
```

That setup comes with a condition. If you sign in with the CLI inside WSL, your code must also run inside WSL so that it finds your sign-in. The developer ran `ant auth login` in WSL and started his script outside it. He fixes the problem by running the reminder script from the same WSL environment.